Halfway through a long refactor, a data engineer watches Claude Code work on her pipeline and realizes that the schema files Claude will need sit in a different folder. Her habit is to stop the response, sort out access and start the request again.

Stopping isn't necessary. The Claude Code command `/add-dir <path>` adds a working directory for file access, and it can be run while Claude is responding:

```
/add-dir ../schemas
```

Once she confirms the add, Claude's next tool call can access the directory. The confirmation is the condition for that access, so she needs to answer it.

Her team also wants its own automation to fire whenever a folder joins a session. Claude Code covers that with hooks: after a successful `/add-dir`, the user's `DirectoryAdded` hooks run. The trigger is a successful add, not merely typing the command.